A custom Claude widget, one that Claude makes in a chat in Claude for iOS (beta on the Pro, Max, and Ultra plans), can go on the Lock Screen:

1. Touch and hold the Lock Screen.
2. Tap "Customize."
3. Tap the area above or below the clock.
4. Choose "Claude."
5. Add "Widgets."

Then tap the widget just added to choose which one it shows. Not every custom widget has a Lock Screen version, and a user whose widget lacks one can ask Claude to add it.